One credential lets a Claude Enterprise organization call both the Claude Enterprise Analytics API and the Usage and Cost Analytics API. The scope behind that access is `read:analytics`, and it is not enough for Admin API endpoints like members and invites, which need other scopes. An Enterprise Admin API key from claude.ai that holds `read:analytics` goes by the name Analytics API key.